**What does `fallbacks="default"` actually pick? One fixed backup model?**

The choice depends on why the request was refused. With server-side fallback, a beta feature of the Claude Messages API, `"default"` retries on whichever model Anthropic recommends for the refusal's category. If a category has no recommended model, the request stays refused, so your code should still expect `stop_reason` to be `refusal` at times. In the Python SDK:

```python
client = anthropic.Anthropic()

response = client.beta.messages.create(
    model="claude-opus-5-6",
    max_tokens=1024,
    fallbacks="default",
    messages=[{"role": "user", "content": "How does input validation stop SQL injection?"}],
    betas=["server-side-fallback-2026-07-01"],
)
print(response.model)
```

This option also spares you from maintaining a list of fallback models.